**Supplying refresh details for a new MCP OAuth credential in Java**

A new OAuth credential for an MCP server can be stored in a Claude Managed Agents vault (a credential store) together with its refresh details: the token endpoint, client ID, scopes, refresh token and client secret. Two scopes such as `channels:read` and `chat:write` are joined by a space into one value. The client secret goes to `clientSecretPostTokenEndpointAuth`. The Anthropic Java SDK's beta class for all of this is `BetaManagedAgentsMcpOAuthRefreshParams`.

```java
BetaManagedAgentsMcpOAuthCreateParams.builder()
    .mcpServerUrl("https://mcp.slack.com/mcp")
    .accessToken("xoxp-...")
    .expiresAt(OffsetDateTime.parse("2026-04-15T00:00:00Z"))
    .refresh(BetaManagedAgentsMcpOAuthRefreshParams.builder()
        .tokenEndpoint("https://slack.com/api/oauth.v2.access")
        .clientId("1234567890.0987654321")
        .scope("channels:read chat:write")
        .refreshToken("xoxe-1-...")
        .clientSecretPostTokenEndpointAuth("abc123...")
        .build())
    .build();
```